**The `base` module for MCP prompt messages**

The `base` module supplies the message types used by prompts in a Python Model Context Protocol (MCP) server, such as `base.Message` and `base.UserMessage`. A prompt function refers to `base.Message` in its return type and can wrap its text in `base.UserMessage`. The server has to import the module before using these types:

```python
from mcp.server.fastmcp.prompts import base
```